The Admin role is a prerequisite for creating an OAuth app for signing in with Claude (beta). You must hold it in a Claude Console organization on the first-party Claude API (`api.anthropic.com`); a claude.ai organization doesn't qualify. An app with a back end, meaning a server that you run, has one more requirement: a way to authenticate as the app. That is either a client secret created in the Console or a signed JWT from an identity provider such as AWS, Google Cloud, or Kubernetes.